Chat and chat message endpoints in the Claude Platform Compliance API page with the cursor parameters `after_id` and `before_id`. When a value cannot be decoded, they return a 400 `invalid_request_error` that names the parameter:

```text
Invalid pagination cursor for 'after_id'
```

Cursors are opaque strings. Take them from the `first_id` or `last_id` of the previous page, and never construct one from an object ID.